You want Claude to show **Continue with Claude** to people who add your connector, but your organization's data setting blocks connector submission in the Claude Console. HIPAA readiness, a customer-managed encryption key, and zero data retention are among the settings with that effect on sign-up from your connector, which is in beta. Since the Console won't take the submission in this case, the step to take is to contact Anthropic support.